`message.data` holds the content of each RTMS WebSocket message in the Zoom plugin's sample handler, and the field read from it depends on the message type. A transcript uses `message.data.text`, a chat message uses `message.data.message`, and a participant joining or leaving uses `message.data.user_name`. Audio chunks are handed over whole as `message.data`. The handler appears in the guide "Retrieve Meeting Details and Subscribe to Events".

```javascript
case 'audio':
  processAudioChunk(message.data);
  break;
case 'transcript':
  console.log(`📝 Transcript: ${message.data.text}`);
  break;
case 'chat':
  console.log(`💬 Chat: ${message.data.message}`);
  break;
```